**Modifying an environment with a gcloud access token**

The output of `gcloud auth application-default print-access-token` can authorize an environment update when it is sent as `Authorization: Bearer $(gcloud auth application-default print-access-token)`. The request also includes `anthropic-version: 2026-10-21` and `anthropic-beta: managed-agents-2026-04-01`, and it goes to a URL that embeds the project, workspace and environment IDs:

```
https://claude.googleapis.com/v1/projects/$ANTHROPIC_GOOGLE_CLOUD_PROJECT/locations/global/workspaces/$ANTHROPIC_GOOGLE_CLOUD_WORKSPACE_ID/invoke/v1/environments/$ENVIRONMENT_ID
```

That is how the beta Update Environment method of the Claude API is invoked on Google Cloud (Anthropic managed).